Developers looking for reference code that deploys a Claude Code Agent on AWS can find an example written with AWS CDK, although it comes with a warning: it is provided as-is, receives no maintenance, and is meant as a starting point only, not a template ready for production. The code dates from a demo built for AWS re:Invent 2025. It sits in the `infrastructure` directory of anthropics/riv2025-long-horizon-coding-agent-demo, an archived GitHub repository.